An eight-message history can shrink to a summary block plus messages 6, 7 and 8. That result comes from a summary request sent to the Claude API when only five messages existed, with three more added before it returned. The application removes those first five, no more and no fewer, and inserts the returned message at the front, ahead of the three newer ones. It does so only when the response's `stop_reason` is `"compaction"`. This replacement is the swap step of background compaction, which is in beta.